A few hours were enough for a from-scratch rewrite of an app in Swift with Claude Code, as Anthropic reported on May 1, 2026. The rewrite came about because founder Kostiantyn Vlasenko lacked an Android phone for testing, which made his first, React Native-based minimum viable product problematic. The app that changed stacks in this way was his stress management product, Respiro.